A prompt for a car-rental damage-report summarizer needs one more round of edits. The developer finds the browser-based testing screen in the Claude Console quicker than a script and is about to drop in a batch of actual reports. The organization has legacy zero data retention (Legacy ZDR), and the developer is signed in to that same organization.

Being in the right organization is not enough. Legacy ZDR excludes any usage in the Claude Console, and the playground is part of that exclusion. The arrangement applies to the Claude Messages and Token Counting APIs, for eligible features listed in the feature eligibility table. To keep real reports under Legacy ZDR, the developer tests them with direct requests to `/v1/messages` using eligible features, and reserves the playground for made-up sample reports.